A question about pricing, legal terms or the specifics of a contract is one to escalate or verify, and so is a question on security, compliance or data handling. The same treatment goes to answers that touch product roadmap commitments or timelines, and to questions about one customer's custom configuration. Claude is given these triggers in the "Escalate or Verify When" list of the `/customer-research` skill, within the customer-support plugin of Anthropic's knowledge-work-plugins repository.